An IT instructor is preparing a handout on command-line tools for working with PDF files. He expects a student to ask whether any of them comes under the GPL, and he wants the right answer ready.

Anthropic's PDF skill answers this in the license list of its advanced reference, skills/pdf/REFERENCE.md in the anthropics/skills GitHub repository. There, poppler-utils is under the GPL-2 License. Of the eight entries in the list, it is the only GPL-licensed one; the others are under BSD, MIT, Apache or Apache/BSD terms.

qpdf, the tool the same reference uses to repair corrupted PDFs and to split large ones, is listed under the Apache License. On the handout, the instructor writes "poppler-utils: GPL-2 License" on one line and "qpdf: Apache License" on the next, citing the reference's list for both.